`model` is the one field of an `agent_with_overrides` object that can never be cleared. In Claude Managed Agents (beta), that object adjusts an agent's configuration for a single session, and `null` normally clears a field. A session always needs a model, however, so sending `null` for `model` gets a 400 response with the error `agent_model_required`. The valid choices are to omit `model`, which inherits it from the referenced agent version, or to supply a replacement such as `{"id": "claude-sonnet-5-6"}`.